**MCP Registry: preview status**

The MCP Registry, the Model Context Protocol (MCP) service at `https://registry.modelcontextprotocol.io` where MCP servers are published, is currently in preview. Until it reaches general availability, breaking changes may occur and its data may be reset. Anyone who runs into a problem with the MCP Registry is asked to report it on GitHub, at https://github.com/modelcontextprotocol/registry/issues.